Setting `DISABLE_TELEMETRY=1`, `DO_NOT_TRACK=1` or `CLAUDE_CODE_DISABLE_NONESSENTIAL_TRAFFIC=1`, which are Claude Code's own settings, keeps a security plugin's usage counts from being sent to Anthropic. Otherwise Claude Code's built-in telemetry carries how many scans started and finished, findings broken down by severity, patches drafted, the step that failed when one fails, how often a scan is suggested after a push, and the Python minor version. The plugin that reports these figures is Claude Security for Claude Code.